The attorney brief in the `worker-classification` skill, part of the employment-legal plugin in Anthropic's claude-for-legal repository, is what Claude provides to a non-lawyer who has not yet reviewed a worker classification with an attorney. One of its items is "What could go wrong." That item names the misclassification theory the proposed arrangement most likely fails on, and adds a prior-audit or settlement overlay if there is one.